A developer who wants to try a tunnel on Claude Platform begins by submitting the access form at https://claude.com/form/mcp-tunnels, since MCP tunnels there are still a research preview. Teams on Claude Enterprise should look for Enterprise-specific instructions, because three jobs have separate steps there: watching expiry dates, dealing with a tunnel that has been compromised, and removing a tunnel altogether.